# Choosing a domain list for a subagent in Claude Managed Agents

In a Claude Managed Agents multiagent session (beta, header `managed-agents-2026-04-01`), the session runs one agent, and further agents appear in the `predefined_agents` list of `subagents`. Each listed agent can put either `allowed_domains` or `blocked_domains` on its `web_search` and `web_fetch` entries. Whichever you choose, the listed agent can reduce what a tool reaches and cannot extend it.

**The subagent should avoid a few hosts.** Give it `blocked_domains`. It retains the `allowed_domains` of the session's agent and loses the blocked hosts inside that set. Block lists accumulate: a host blocked by any list that applies to the thread is out of reach.

**The subagent should use a small subset of sites.** Give it `allowed_domains`. Allow lists intersect, so a host is reachable only when both the subagent's list and the session agent's list cover it. If the session's agent allows `example.com` and the subagent allows `docs.example.com`, the subagent reaches `docs.example.com` but not `api.example.com`.

**The subagent needs a site that the session's agent does not allow.** Adding it to the subagent's list has no widening effect. When the allow lists share no domain at all, the tool is still offered to that agent, yet each call fails with `url_not_allowed` and text that includes `no domain is permitted`. The tool description gives the model the same information. Keep every listed agent's `allowed_domains` inside the session agent's list.

**The entry is the session's agent itself.** This entry carries no web settings to choose:

```json
{"type": "self"}
```

It follows whatever web settings the session's agent currently has.